**Conversation text missing from Claude Code telemetry errors**

Text quoted from a conversation stays out of certain telemetry records unless your Claude Code settings are configured to record prompts, replies and tool content. Claude Code 2.1.359 put this rule in place on January 5, 2027. The records it affected were the API errors that Claude Code reports through OpenTelemetry.